A ski resort's lesson-scheduling agent told an instructor the wrong meeting point, and the conversation has since been deleted. The developer is about to build a side table that maps every model reply to its conversation and to the staff involved.

Self-hosted Claude Managed Agents, where you run the server, database, and sandboxes, already keeps such a record for each model reply. An administrator can use it to find the session and the people behind the reply. By default a record lasts 45 days, and deleting the session doesn't remove it.

The record won't show what was said, because it holds no conversation content. It holds IDs and, when the server uses single sign-on, people's identifiers, which can be email addresses. The resort should therefore look up the reply within the 45 days and expect to learn who and which session, not the wording.